Suppose a project adds `"axScreenReader": true`, or a `CLAUDE_AX_SCREEN_READER` entry under `env`, hoping to enable screen reader mode for people who run Claude Code in it. Neither entry switches the mode on, because Claude Code disregards both at the project level, whatever value they carry. The rule covers the two project settings files, `.claude/settings.json` and `.claude/settings.local.json`.